**Q: My reading of `/review-contract` is that the minor points are meant to be bargaining chips for the mid-priority ones. True?**

True. The `/review-contract` skill in the Legal plugin of Anthropic's knowledge-work-plugins repository sorts proposed contract edits into three tiers: Tier 1 Must-Haves (deal breakers), Tier 2 Should-Haves (strong preferences), and Tier 3 Nice-to-Haves (concession candidates). Its strategy reads: "Lead with Tier 1 items. Trade Tier 3 concessions to secure Tier 2 wins. Never concede on Tier 1 without escalation." For example, a notice period preference (Tier 3) could be traded for termination flexibility (Tier 2). A Tier 1 issue, such as uncapped liability, is raised first and cannot be given up unless it has been escalated.